**Q: I put `disableWindowsBashCommandSplit` in my `~/.claude/settings.json`. Right place? And what do the two values do?**

That is the wrong file. Claude Code allows `disableWindowsBashCommandSplit` only in managed settings, the ones your organization deploys, so it doesn't belong in user, project or local settings. An admin sets it in `managed-settings.json`:

```json
{
  "disableWindowsBashCommandSplit": true
}
```

The key is a Boolean that applies on Windows, defaults to `false`, and needs Claude Code v2.1.319 or later. With `true`, Claude Code hands a long Bash command to Git Bash as one argument, where it can be truncated. With `false`, the key doesn't stop the split: when Claude Code divides a long command into several arguments, Git Bash reassembles it before running it.